**One request or two for a customer's bucket and Human Review?**

*With the Admin API I normally change one setting per call. Attaching the customer's bucket to their EFS workspace was rejected as my first call. Human Review hasn't been touched yet.*

Use one request. When you offer Enterprise Frontier Safeguards (EFS), Anthropic refuses to attach a bucket or key to a workspace that still has Anthropic Human Review on, which is why your first call failed.

Send a single Admin API request that sets both storage fields, so that the bucket is attached and Human Review is turned off together. Turning off Human Review has conditions of its own: the Compliance API must be on, and the workspace can't be the Default Workspace.